**Scaffolding a React component, its tests and its story from templates**

To create a React component together with its tests and Storybook story, a Claude Code skill can bundle one template per output file and name the placeholders to fill. An example in the claude-code-setup plugin's skills reference does so with these instructions:

```yaml
Use templates in [templates/](templates/) directory:
1. Generate component from component.tsx.template
2. Generate tests from component.test.tsx.template
3. Generate Storybook story from component.stories.tsx.template

Replace {{ComponentName}} with the PascalCase name.
Replace {{component-name}} with the kebab-case name.
```

Claude cannot start this skill on its own, since `disable-model-invocation: true` is set. The example, found in anthropics/claude-plugins-official, is called `new-component`.